After a successful pilot with one squad, an IT administrator at a manufacturer must extend vulnerability scanning to six more teams. He wants team leads to set up their own scans and the central security group to see everything. In Claude Security, a beta feature for Claude Enterprise accounts, admins handle this with custom roles. By configuring the capabilities in custom roles, he decides which RBAC (role-based access control) roles can create Projects, the groups of repositories that Claude scans, and who can view, triage, or manage all Projects. He lets the leads' role create Projects and lets the security group manage all of them. Inside a single Project, Share gives specific members Full, Triage, or View.